**Q: I'm new to Claude Code. If `dontAsk` mode denies anything that would prompt me, can Claude do anything at all in it, even read my files?**

Yes. `dontAsk` denies calls that would have needed your approval, so actions that need no approval in Manual mode (the mode whose config value is `default`) still run. Examples are file reads inside your working directories and read-only Bash commands.

You can widen what runs by pre-approving it. Most calls approved by your `permissions.allow` rules or by a PreToolUse hook run too. "Most" is deliberate, because some calls can't be approved that way, such as a read from a network path or a recognized critical-path removal like `rm -rf /`.